# Timeline of one session in the OpenShell demo

This sequence follows a Claude Managed Agents session through the NVIDIA OpenShell demo in anthropics/claude-quickstarts, as seen from the host running `./start.sh`.

**Waiting.** The host runs `ant beta:worker poll` against a self-hosted environment, a work queue that your own machines draw sessions from.

**A claim.** Whenever a session has something to run, it gets a queue entry called a work item. The poller claims it and calls its `--on-work` script, `on-work.sh`. The log shows:

```
[on-work] session=sesn_... work=sesn_... sandbox=shs-... (creating)
```

**The worker starts.** The script launches `ant beta:worker run` inside the session's OpenShell sandbox. The worker receives its own session's token, piped in over stdin. The environment key is never passed into the sandbox. The worker's lines, such as `executing tool ...` and `dispatched tool ...`, follow in the log.

**About ten seconds after the sandbox starts.** Expect a single warning:

```
level=WARN msg="stream disconnected; reconnecting"
```

OpenShell reloads its settings once at this moment and closes the sandbox's open connections. The worker reconnects, and no tool call is lost.

**While the agent works.** `on-work.sh` keeps waiting. The `ant` CLI stops a work item as soon as the `--on-work` script returns, so the script has to wait until the worker exits. One poller serves one session at a time.

**About a minute after the agent finishes.** The worker prints `session idle after end_turn; stopping` and exits, and the script logs `[on-work] ... worker exited rc=0, stopping shs-...`. The agent's report was already available earlier, as soon as the tool calls stopped.